**The `page` parameter on Plugins API lists**

`page` takes the cursor for the next batch of results on list endpoints of the Claude Enterprise Plugins API. The first request omits it and returns up to `limit` rows along with `next_page`. Copy that `next_page` value, unchanged, into `page` on the following request, and continue until `next_page` is `null`.

```
GET /v1/organizations/plugins?limit=20
GET /v1/organizations/plugins?limit=20&page=<next_page from the previous response>
```

The cursor is opaque, so never parse it, edit it, or build one yourself.